**Mythos 5 and a tabletop campaign keeper**

Game masters use a campaign-tracking bot that remembers sessions across a season, and it must shrink old lore without stalling play. Its developer prototyped on Claude Mythos 5 and now plans to deploy through Amazon Bedrock (bedrock-runtime).

Background compaction, which summarizes history in a side request and swaps the result in afterward, is in beta there through the InvokeModel API, with `compact-2026-09-04` sent in the request body. Claude Mythos 5 is absent from the bedrock-runtime list, though two other Mythos versions are on it.

| Family | Versions supported on bedrock-runtime |
| --- | --- |
| Claude Fable | 5.2, 5.1, 5 |
| Claude Mythos | 5.2, 5.1 |
| Claude Opus | 5.6, 5.5, 5, 4.8, 4.7, 4.6 |
| Claude Sonnet | 5.6, 5.5, 5, 4.6 |
| Claude Haiku | 5.5 |

To remain in the same family, the developer picks Mythos 5.2 or Mythos 5.1.